**Prerequisites for Enterprise Frontier Safeguards on Claude Models on Google Cloud (Anthropic managed)?**

*Which Google Cloud role do I ask for, and is anything else required? We want to bring our own encryption key.*

Ask for `roles/claude.admin` on the Google Cloud project whose organization is going to use Enterprise Frontier Safeguards (EFS). Beyond that role, your organization must have been given access to EFS, which is in beta. Be aware that obtaining access can alter settings permanently.

Since you plan to supply your own key, there's a third requirement: customer-managed keys have to be turned on for the organization. That one applies only when you bring a key. Doing so is optional, and a workspace without your key uses an Anthropic-managed key.